# Incident review: three different 400s during a move from Opus 4.8 to Claude Fable 5.2

**Summary.** A team pointed its Claude API service at Claude Fable 5.2. Every call returned `400 invalid_request_error`, and it turned out that three separate problems were present.

**First cause: data retention.** The team spent an hour validating JSON before reading the message: "In order to access this model, your organization or workspace must have data retention enabled." Fable 5/5.1/5.2 and Mythos 5/5.1/5.2 require 30-day retention. With zero data retention (ZDR), or any period shorter than 30 days, all requests to these models fail, however valid the payload is. ZDR is possible only when Anthropic expressly authorizes it. This workspace was below 30 days, and no edit to the request body could have helped.

**Second cause: an explicit off switch.** One endpoint sent `thinking: {type: "disabled"}`, which Opus 4.8 and 4.7 accept. The Fable and Mythos models listed above reject it at any effort level. The team deleted the `thinking` parameter from that endpoint.

**Third cause: a fixed thinking budget.** An older, rarely used code path still sent `thinking: {type: "enabled", budget_tokens: N}`. That form is removed on Fable 5/5.1/5.2, and equally on Claude Opus 5.6, Claude Sonnet 5.6, Claude Opus 5.5, Claude Opus 5, Opus 4.8 and Opus 4.7. The replacement was:

```json
{"thinking": {"type": "adaptive"}}
```

**Considered alternative.** An engineer proposed Claude Opus 5.6 as a way around the retention error. It returns the same 400 unless Anthropic has authorized the organization to use it with ZDR, and on a cloud platform 30-day retention may need turning on. Claude Opus 5.5 and Claude Sonnet 5.6 carry no such requirement.

**Action item.** The runbook now checks the retention configuration before anyone debugs a request body for these models.